Zero Data Retention, when enabled for an organization, rules out Claude Code cloud session features. Members can't use `/web-setup`, the terminal command that sends a local `gh` CLI token to a Claude account, and they can't use other cloud session features. Customer-managed encryption keys (CMEK) bring a similar restriction: an organization that uses CMEK can't start cloud sessions either.